**A colleague mentioned a slash command that handles the Claude API version upgrade. What do I type?** I inherited an app on API version `2023-06-01`, I've never done a migration, and I've been asked to get it onto `2026-10-21`.

**Answer:** Your colleague means this command, which is the easiest way to upgrade code between those two versions:

```text
/claude-api api-version
```

It helps to know what the upgrade consists of, so you can review the result. You switch to `2026-10-21`, either by installing the first SDK version that uses it or by setting the `anthropic-version` header. You update your code for the breaking changes and for the new SDK or CLI version. You then test against `2026-10-21` before releasing. On Amazon Bedrock, calls to models numbered 4.6 or lower stay on their current API version.